The native binary of Claude Code shrank in version 2.1.251. An install-size improvement in that release made it about 5 MB smaller. The release also removed syntax highlighting for six rarely used languages: 1c, gml, isbl, mathematica, maxima, and sqf. The changelog puts the effect of that removal at a binary 2.5 MB smaller.